**Our nonprofit already works in Claude. I heard we can get at Kindora's funder search from inside Claude. Is that right?**

Yes, that is right. Kindora has an MCP connector, and its purpose is to let nonprofits access Kindora's prospecting tools directly within Claude. Prospecting here means identifying which funders a nonprofit should approach. Kindora, co-founded by Justin Steele, uses Claude to evaluate funder fit the way a program officer would, filtering thousands of potential matches down to the few worth pursuing. Anthropic's Kindora case study describes the MCP connector as the way to reach those tools from within Claude.